Adspirer Social Ads manages the money side of Meta Ads and TikTok Ads campaigns, according to its Claude marketplace listing. It handles bids and bid strategies, and it paces spend so that budgets land where the user wants them. The agent also moves money toward whatever is converting. When something needs a human decision, it flags the item.